A consultant delivers the same auction catalog description tool to three clients: one on Amazon Bedrock, one on Claude Models on Google Cloud (Google managed), and one on Claude in Microsoft Foundry. All three ask how to choose where the model runs, and the consultant's usual answer, the Claude API's `inference_geo` request parameter, applies to none of them.

On Amazon Bedrock and on Google-managed Claude Models on Google Cloud, the endpoint URL or inference profile determines the inference region. The choice is therefore made by which endpoint or profile the tool calls.

On Claude in Microsoft Foundry, deployments hosted on Azure can use the US Data Zone Standard deployment type, which keeps inference within the United States.

The Anthropic-managed Google Cloud offering is a different product, and it does accept `inference_geo`.